**Q: So I've got a fix for Anthropic's Rust SDK that is, strictly speaking, a tiny bit breaking. Should I ask in my PR for a breaking release to go with it?**

No. The anthropic-sdk-rust CLAUDE.md says a breaking release is rare and a maintainer's call, and that a small, technically breaking change doesn't warrant one. Describe the compatibility impact in the pull request instead of asking for such a release. In that file a breaking release means a major version, or a minor version while the library is below 1.0. If your change alters behavior that users could depend on, it waits for either a deprecation cycle or the next breaking release.